**How do I open the Claude for Government portal? What's the URL?**

Open a browser and go to your agency's Claude for Government address followed by `/gateway`. The first part of the URL is your own agency's address, and `/gateway` is the path you add after it. Which views you can reach there depends on your role. Organization owners land on the organization admin view, and members with no administrative role land on their account view. To switch between the views available to you, use the link in the page footer.